A newly opened workplace investigation needs somewhere to record the allegation, the sources to gather and the documents reviewed. Three files cover those jobs: `log.yaml` holds the matter details and entries, `sources-checklist.yaml` is generated from the investigation type, and `documents-reviewed.yaml` tracks document review. All three sit in one folder, `~/.claude/plugins/config/claude-for-legal/employment-legal/investigation-[matter-slug]/`. Claude is instructed to create them in Mode 1, Step 2 of the internal-investigation skill, which belongs to the employment-legal plugin in Anthropic's claude-for-legal repository on GitHub.